**The entity-compliance skill's four questions for a new jurisdiction**

The entity-compliance skill in Anthropic's claude-for-legal corporate-legal plugin has Claude ask four questions when a jurisdiction is absent from its reference table of filing requirements. First, what type of filing is required: annual report, franchise tax, confirmation statement, annual return or something else. Second, when it is due: a fixed date like May 1, an anniversary month or other. Third, the typical fee, where an approximate figure or "unknown" is acceptable. Fourth, who the registered agent or local filing agent is there.